A Managed Agents agent, in the Claude Managed Agents beta, is a persistent resource: one creation step produces it, and from then on application code, in Rust or otherwise, refers to it by ID. The recommended definition takes the form of files. The agent and its environment are both written as version-controlled files, and the CLI command `ant apply` syncs those files to the platform.